Billing under preserved thinking follows usability. On Claude models that have this feature, such as Claude Sonnet 5.5, a thinking block (Claude's reasoning from an earlier turn, returned by your code) that the model can use remains in context and is charged as input. A block that the Claude API drops because the current model can't read it, or because it belongs to another account, is not billed.